A team running a legal-research service generates thousands of long case summaries overnight through the Claude Message Batches API. A few summaries come back unfinished, and the developer has been resubmitting those from scratch, paying again for text that Claude already wrote.

Resumable Messages, a beta feature enabled with the `resumption-2026-10-08` header, fits this job. A request inside a Message Batch that enables it can pause before Claude finishes its turn, and that turn can be continued in a later batch. The pause belongs to the single request. The batch as a whole doesn't pause: it still runs to its end, and the developer collects results as usual. The team then picks out the paused summaries, puts them in a new batch with their resumption tokens, and Claude carries on with the same turn.